`model` and `speed` are the only settings that the TypeScript, C#, Java, and Ruby SDKs apply from a fallback entry during a stream. A fallback entry is one item in the model list used by client-side fallback, the beta Claude Platform middleware that retries refused requests. Other settings on the entry are ignored in a stream in those four SDKs. To have such a value take effect, set it on the request itself or turn off streaming for that request.